A podcast host preparing an episode on developer tools wants an origin story: who first decided that AI apps needed a shared way to reach other software, and what annoyed them enough to act?

The Model Context Protocol (MCP), an open standard for connecting large language models to external systems, was created at Anthropic by David Soria Parra and Justin Spahr-Summers. The idea started with David's frustration at constantly copying code between Claude Desktop and his Integrated Development Environment (IDE). He recognized this as a classic M×N problem, in which multiple applications need multiple integrations. David then pitched Justin on building a protocol to solve it, and the two designed MCP together.